DG2, Deepgram's effort to rebuild itself as an agentic company, started with a real-world bake-off of Claude Code against other coding agents. Four things mattered most: raw model quality on Deepgram's Rust, Python and infrastructure-as-code codebases, fit with existing internal tools, the ability to verify its own work, and zero-friction access for every engineer. After Claude Opus 4.6 arrived, one of Deepgram's power users said, "The model is just better, full stop."